`updated_at.gte` is a time filter on the Claude Enterprise Compliance API local session list, `GET /v1/compliance/apps/sessions/local`. It bounds results by last activity instead of first, returning sessions whose last inference call (a Claude API call made by the client) is at or after the time you give. You can combine it with the `created_at` filters, and doing so changes neither ordering nor pagination. Its intended use is polling for sessions active since an earlier pass.